**New to Realize here. How would I find out which audiences or time zones I can pick from when using Claude?**

Use discovery, a component of the Realize Plugin in the Claude plugin marketplace. It looks up Realize targeting metadata, audiences, publishers, conversion rules, time zones and CTA (call-to-action) types. The component is meant for two situations: when a user asks a question of the form "what X is available", and when a user needs an opaque ID, meaning an identifier that can't be guessed from a name and has to be looked up. Asking which audiences or time zones are available is the first kind of request.